An analyst at a furniture retailer wants to submit product-review jobs to Claude as groups, look up one group later, and see all the groups on record. He searched the top level of the Python client for such a feature and found nothing.

In the Anthropic Python SDK, message batches sit one level down, under `client.messages.batches`. Three methods cover his needs:

```python
batch = client.messages.batches.create(**params)            # POST /v1/messages/batches
batch = client.messages.batches.retrieve(message_batch_id)  # GET /v1/messages/batches/{message_batch_id}
page = client.messages.batches.list(**list_params)          # GET /v1/messages/batches
```

Both `create` and `retrieve` return a `MessageBatch`, so one type describes a batch whether it was just made or fetched by its ID. The `list` method returns `SyncPage[MessageBatch]`, a page type holding batches. In the code, `client` is the SDK's client object, and `params` and `list_params` are dictionaries of keyword arguments.